**Where does the `aia-generation` skill learn how our team does impact assessments? I'd like to look at the file myself.**

The skill, part of the ai-governance-legal plugin in anthropics/claude-for-legal, reads your team's practice profile at this path:

```
~/.claude/plugins/config/claude-for-legal/ai-governance-legal/CLAUDE.md
```

Look for the heading `## Impact assessment house style`. That part of the file records four things: what triggers an impact assessment at your company, the structure template extracted from the seed assessment (the reference impact assessment your team supplied), the typical depth, and who signs off. Confirming that this house style is populated is the first step of the skill's workflow.